The refusal category is a value that comes with a refusal on Claude Platform. Each value of the category covers a particular scope and is returned by particular models. The reference topic Refusal categories goes through the values and gives three things for each: what it covers, which models return it, and how a developer should handle it.